**How the two legacy Claude Enterprise plans charge for usage**

Two older arrangements remain in some Claude Enterprise organizations until their next contract renewal. Neither is sold on new contracts, and they treat usage in opposite ways.

The first arrangement uses Chat and Chat + Claude Code seats. It is usage-based, which means that the seat fee and the cost of consumption are two separate charges. Seat fees are billed annually. Usage is charged apart from those fees at API rates. When the plan is sales-assisted, usage is billed in arrears, that is, after it has been consumed. This matches how usage billing works on the current single Enterprise seat.

The second arrangement is the seat-based plan, with Standard and Premium seats. Here each seat carries a flat monthly fee, and a usage allowance is part of what that fee buys. When a team member reaches the included limits of their seat, usage credits are the mechanism that lets the person keep working.

| | Chat / Chat + Claude Code | Standard / Premium |
|---|---|---|
| Model | Usage-based | Seat-based |
| Seat charge | Billed annually | Flat monthly fee per seat |
| Usage | Separate charge at API rates | Allowance included in the seat fee |

The practical consequence shows up in budgeting. A finance team on Standard and Premium seats starts from a fixed per-seat figure and adds usage credits for work beyond the included limits. A team on Chat and Chat + Claude Code seats has to treat usage as a charge of its own, on top of the annual seat bill.